"Multiplayer agents" is the term Anthropic uses in its article "Building effective human-agent teams" for AI models that work with many different humans at the same time. They resemble regular agents in having their own memory and skills. They differ in holding their own credentials and in living in the places where work happens, which at Anthropic means team collaboration tools like Slack.